A property agent on a virtual tour asks to move the camera at the house, then waits without knowing whether the answer was yes. Kenji, the developer of the tour site, wants to show the outcome. In the Zoom Video SDK for Web, the reply to a camera control request arrives through `far-end-camera-response-control`.

```typescript
client.on('far-end-camera-response-control', (payload: {
  userId: number;
  displayName: string;
  isApproved: boolean;
  reason?: FarEndCameraControlDeclinedReason;
}) => {});
```

Kenji reads the boolean `isApproved` to tell approval from refusal. `userId` is a number and `displayName` is a string. The `reason` field, of type `FarEndCameraControlDeclinedReason`, is optional, so his code handles responses that arrive without it. The events reference in the Zoom plugin, a partner-built Claude plugin in Anthropic's knowledge-work-plugins repository, lists this event next to its counterpart, `far-end-camera-request-control`.